Sign in with Claude, the beta feature that lets people log in to an application with their Claude account, has an organization requirement for the developer. The developer needs a Claude Console organization, and it must be on the first-party Claude API (`api.anthropic.com`). This is one of the points to check before starting to build.